**How do I check that the steps in a KB article actually work before customers rely on them?**

Test the article. The knowledge base (KB) writing best practices in the /kb-article skill, part of the customer-support plugin in Anthropic's knowledge-work-plugins repository, offer two ways to do it. You can follow the steps yourself, or you can have someone unfamiliar with the topic follow them. The skill words this as an either-or choice: "follow the steps yourself or have someone unfamiliar with the topic follow them." Its guidance for how-to articles makes a related point, advising authors to test the steps themselves or verify them against a recent ticket resolution.